**Same class name, different namespace: Models params in C# and Java**

Identical class names make this upgrade easy to get half right. For Claude API version `2026-10-21`, the non-beta `ModelListParams` and `ModelRetrieveParams` no longer have `Betas` in C#, or `betas()` and the builder's `betas` and `addBeta` in Java. Moving the call to `client.Beta.Models.List(new ModelListParams { Betas = [beta] })` or `client.beta().models().list(ModelListParams.builder().addBeta(beta).build())` is one step; the imports must change too.

```csharp
// Before
using Anthropic.Models.Models;

// After
using Anthropic.Models.Beta.Models;
```

```java
// Before
import com.anthropic.models.models.ModelListParams;

// After
import com.anthropic.models.beta.models.ModelListParams;
```

Java's `ModelListPage` import also moves to `com.anthropic.models.beta.models`.